**Chat inputs and nested scrolling in MCP Apps**

MCP Apps, which are interactive interfaces within Claude's conversational flow, should not include chat inputs or conversational UI that replicate Claude's own features. They should also avoid nested scrolling. The reason for the scrolling rule is that an inline card, the compact component embedded directly in the conversation, is supposed to auto-fit its height to its content.